Signing a contract, sending redlines to a counterparty, and accepting or declining a renewal are points where the commercial-legal plugin in anthropics/claude-for-legal promises non-lawyers a pause. There it asks whether they have reviewed with an attorney and puts together a short brief to make that conversation fast. They also receive findings and questions to ask, framed as research for attorney review, in place of a verdict such as "GREEN — sign it." Research, review, drafting and tracking all stay available. The cold-start-interview skill has Claude explain this a single time, without repeating it on each output.